With the `ant` CLI, a Claude API request body is assembled by the tool rather than typed out as JSON, which is what `curl` calls for. The CLI accepts two kinds of input for the body: typed flags, such as `--model` and `--max-tokens`, or YAML supplied on stdin (standard input). When a string field should hold the contents of a file, an `@path` reference tells `ant` to inline that file into the field.

```bash
ant messages create \
  --model claude-opus-5-6 \
  --max-tokens 1024 \
  --message '{role: user, content: "Hello, Claude"}'
```